**Tool span names: `anthropic.tool_use`, `anthropic.mcp_tool_use`, `anthropic.custom_tool_use`**

These three prefixes begin the names of OpenTelemetry tool spans from the Anthropic SDK and the Claude API. A full name is the prefix, a space, and the tool's name: `anthropic.tool_use <tool>`, `anthropic.mcp_tool_use <tool>` or `anthropic.custom_tool_use <tool>`. One example is `anthropic.tool_use bash`. The type of tool determines which prefix is used, and every tool span has the kind `INTERNAL`.